**Q: Fields in the payroll-prep totals block?**

In the run sheet of the payroll-prep skill, part of Anthropic's Small Business plugin, the totals block lists the pay period, pay date, number of people, regular hours, overtime hours, PTO (paid time off) hours, gross wages, employer taxes, total cash, the prior period's amount with the percentage change, and the number of open flags. The template, with its sample values:

```
Pay period      Mar 2 – Mar 15
Pay date        Mar 20

People                    5
Regular hours         182.0
Overtime hours         32.0
PTO hours              16.0

Gross wages       $ 9,840.00
Employer taxes    $   812.00
Total cash        USD 10,652.00

Prior period      $ 8,960.00   (+9.8%)
Open flags                 2
```

The employer taxes figure is shown only when the payroll provider supplies it.